Claude Platform OAuth is a Beta Service, meaning prerelease software. Anthropic provides it under the developer's agreement with Anthropic, such as the Commercial Terms of Service, and under the Service Specific Terms. During the beta, its endpoints, parameters, and behavior can change. The service, which lets people approve a product's requests with their Claude account, might not be suitable for production use.